**$C, the per-case cost in an eval estimate**

$C is the cost of one case in an eval of a Claude app, computed from the pilot run's median input and output tokens at the model's $/MTok (dollars per million tokens) prices. It feeds the total for a full run:

```
N cases × R reps × $C
```

R is the number of repetitions per case. The formula is presented with the pilot size M, the token range, low-high ranges for both $C and the total, and the expected minutes, so that each assumption can be inspected.